Audit logs and events, webhooks, domains and AuthKit applications (AuthKit being WorkOS's user management offering) are among the WorkOS records that Claude can read on a user's behalf. So are organizations, users and their memberships, single sign-on (SSO) connections, Directory Sync directories and the users in them, and the roles, permissions and groups of role-based access control (RBAC). Querying these and other kinds of data is a capability of the WorkOS connector for Claude.